**Signed in, but rejected as the wrong person**

A field inspector named Tobias wants his old conversations from Claude for Government Web, the web app, to show up in Claude Desktop, which his agency has connected to Claude for Government. He starts the web app import, signs in through the browser tab that opens, and gets the message "The account does not match your organization."

This message most likely means that Tobias signed in with a different account or a different organization. To fix it, he goes back to the import dialog in Claude Desktop, clicks **Sign in** again, and uses his work account in the browser tab. The import also requires that the work email address on his web app account match the one on his account in Claude Desktop, so that is the address he should use.